Sofia forwards her agent's alerts to a monitoring tool and is drawing up a list of what could arrive. She knows about the alert for stalled approval requests and wonders what else to plan for.

In Claude Agent SDK sessions, Claude Code runs the `Notification` hook, the callback that receives system notifications, for a few types. One is `permission_prompt`, which comes after a permission request has waited about six seconds on the `canUseTool` callback and needs TypeScript Agent SDK v0.3.233 or later, or Python Agent SDK v0.2.139 or later. The others are `elicitation_complete` and `elicitation_response`, which cover user-prompt elicitation flows, and `plugin_notification`, which fires when a mod calls `$.ui.notify`.

One registration without a matcher, `"Notification": [HookMatcher(hooks=[notification_handler])]` in Python, sends these notifications to her callback.